The Synapse.org listing in the Claude marketplace, which offers search and metadata tools for Synapse scientific data, includes a request about data handling. It asks anyone using an MCP server (a server that supplies tools to Claude) to review Anthropic's data handling policies in order to understand how their data is processed. It links two separate policy collections:

- Consumer accounts: https://privacy.claude.com/en/collections/10672565-data-handling-retention
- Commercial accounts: https://privacy.claude.com/en/collections/10672411-data-handling-retention